Backdrop, BasaltLabs' plugin of animated backgrounds for Claude Desktop, does not limit users to the backgrounds already in its gallery. According to its Claude marketplace listing, a user can make their own animated background at no cost and then share it. Making one is offered as an alternative to picking an existing background and pasting its command.